**Reading a Claude Files API Program Through Its Four Imports (Java SDK)**

An import block often summarizes what a class does. The Java program below uploads a PDF through the Claude Files API and prepares a document block that points to it, and each of its four imports marks one part of that job. The program calls `client.files()` without a beta header, so it requires Java SDK 2.56.0 or later.

```java
import com.anthropic.models.files.FileMetadata;
import com.anthropic.models.files.FileUploadParams;
import com.anthropic.models.messages.DocumentBlockParam;
import java.nio.file.Paths;

FileMetadata meta = client.files().upload(
    FileUploadParams.builder()
        .file(Paths.get("/path/to/doc.pdf"))
        .build());

DocumentBlockParam doc = DocumentBlockParam.builder()
    .fileSource(meta.id())
    .build();
```

`com.anthropic.models.files.FileUploadParams` is the input type. It is assembled with a builder and handed to `client.files().upload(...)`.

`java.nio.file.Paths` comes from the JDK and turns the string `"/path/to/doc.pdf"` into a path. It is the one import that depends on where the content lives. The builder also has `.file(InputStream)` and `.file(byte[])`, so a program that receives a stream or holds the bytes in memory can upload them with no file on disk.

`com.anthropic.models.files.FileMetadata` is the output type. The upload returns it, and it offers `id()` for the file's identifier and `expiresAt()` for its expiry.

`com.anthropic.models.messages.DocumentBlockParam` sits in the `messages` package, apart from the two `files` types. It belongs to the second step. Its builder method `.fileSource(...)` accepts the ID of an uploaded file, which is how a message refers to that file.

The order of the two statements follows from the types: `meta.id()` exists only after the upload returns, so the upload comes first and the document block second.